A postdoc who designs small proteins from scratch has noticed that her write-ups swing between overselling a design and hedging so much that nobody can act on them. She wants fixed, careful wording for what a computational check can and cannot show.

Anthropic's `life-sciences` repository on GitHub includes the binder-gauntlet skill, which designs and checks de novo miniprotein binders. The skill ships a reference file, `references/honest-limits.md`, with caveat sentences grouped under binding evidence, developability and scope. Its heading instructs Claude to use them "verbatim or close to it" in the design dossier, the file `dossier.md` that a run produces.

She can install the skill in Claude Code:

```
/plugin marketplace add anthropics/life-sciences
/plugin install binder-gauntlet@life-sciences
```

After a run she reviews `dossier.md` alongside `report.md` and `designs.csv`.